`version` is an optional query parameter of Get Agent (Amazon Bedrock), the beta Claude API endpoint `GET /anthropic/v1/agents/{agent_id}` for Managed Agents. It is a number in int32 format, and it chooses which version of the agent comes back. If you leave it out, the endpoint returns the agent's most recent version. If you include it, the value must be at least 1.

```
GET /anthropic/v1/agents/{agent_id}?version=1
```